Two tool names, `create_slides` and `apply_theme`, make up the whole tool list of one presentation plugin in the Claude marketplace. That plugin generates presentation slides with AI from a topic the user names, and its listing counts choosing layouts and themes among its features. Both tools are provided by SlidesGPT, which can be added to Claude.